# A browser session can cause Claude Tag's organization-mismatch error

Someone can have an account in the right Claude organization and still be told in Slack that the workspace is "connected to a different Claude organization." One cause is the browser: if it is already signed in to a different Claude account, that account gets used in place of the intended one. This is how Claude Tag's **Connect Claude account** flow picks the account, so signing out at claude.ai first lets the person sign in with the right one.